A property-management firm had Claude working with its lease server, which shares a Kubernetes namespace with the connecting pods. An engineer then allowed outbound traffic to a repairs server in another namespace, and the lease server stopped responding.

The firm runs the MCP tunnel stack in Claude Enterprise through the Helm chart, with `networkPolicy.egress.enabled: true` limiting the tunnel pods' outbound traffic on a network plugin that enforces NetworkPolicy. The value at fault is `networkPolicy.egress.mcpServers`. While that list is empty, it allows all pods in the release's namespace, which is why the lease server worked without an entry. The first entry ends that default.

Once the list has any entry, it must name every MCP server that the stack routes to, including those in the release's namespace. The engineer adds an entry for the lease server beside the repairs server in `values.yaml` and applies the change.